A small architecture firm uses an agent to check building plans a few times a week. Its tools run on the firm's own server, and the developer dislikes keeping a process polling around the clock for work that rarely arrives.

With Claude Managed Agents (the `client.beta` API), a self-hosted sandbox is an environment with `config.type: "self_hosted"`: Anthropic runs the agent loop, and a worker on your infrastructure executes the tools, taking jobs from Anthropic's work queue. The always-on approach is `EnvironmentWorker.run()`, which loops until cancelled. The alternative that fits this firm is webhook-driven wake. Register a webhook for `session.status_run_started`, and begin processing the queue only when that event arrives to say a session run has started. The worker uses a poller with `drain=True`, which stops once the queue is empty, and passes each claimed item to `handle_item()`.